# Questions about activity that continues after a Claude Enterprise sign-out

The beta Admin API request `POST /v1/organizations/users/{user_id}/sign_out` signs a Claude Enterprise member out of Claude on every browser and device. Some activity carries on afterward.

**Why is the member's Claude Code cloud session still running?**
The request doesn't end cloud sessions, neither those on Anthropic's infrastructure nor those in your self-hosted environments. Work that was in progress at the time, or that begins soon after, can fail while the session itself goes on.

**Why did a new session start overnight?**
A routine is one explanation. The person's routines that run on a schedule or on GitHub events keep launching sessions after a sign-out.

**Would the Sign out everywhere action in claude.ai stop those?**
It wouldn't. That action on the Members page also leaves cloud sessions and routines running.

**An app is still signed in under another organization. What ends that?**
OAuth tokens for other organizations are untouched. Repeat the request in each of those organizations with that organization's own key. The user `id` is identical everywhere, so the path stays the same.

**What about a token tied to no organization?**
An OAuth token issued to the person's account keeps working, and this request is unable to end it.

**Does the member's computer get unlinked from Cowork?**
No, linked computers keep their link.

**Is anything wiped from the member's phone or laptop?**
Nothing is. Content already stored on a device remains there after the request.